# Briefing: Managing Users Through the Beta Zoom GraphQL API

**Coverage.** According to the GraphQL reference in the Zoom plugin, a partner-built plugin in Anthropic's knowledge-work-plugins repository, Users is the only entity in the beta that fully supports both queries, which read data, and mutations, which change it. Meetings and Webinars come next, with full queries and partial mutations.

**Access.** Calls are authenticated with OAuth 2.0, as on the Zoom REST API, and carry the headers `Authorization: Bearer <access token>` and `Content-Type: application/json`. Server-to-Server OAuth and user-authorized OAuth are both supported. Access tokens last 1 hour.

**Reading.** A single account is fetched with `user(id: $userId)`, where `$userId` has the type `ID!`. The example asks for fields including `timezone`, `createdAt` and `lastLoginTime`. A list comes from `users(first: 100)`, which returns `edges` of `node` objects (`id`, `firstName`, `lastName`, `email`, `department`, `type`, `status`) plus `pageInfo` with `hasNextPage` and `endCursor`.

**Creating.** The `createUser` mutation takes an input of type `UserCreateInput!`:

```graphql
mutation CreateUser($input: UserCreateInput!) {
  createUser(input: $input) {
    id
    email
    firstName
    lastName
    type
  }
}
```

```json
{
  "input": {
    "action": "CUST_CREATE",
    "userInfo": {
      "email": "newuser@example.com",
      "firstName": "John",
      "lastName": "Doe",
      "type": "BASIC"
    }
  }
}
```

**Updating.** An existing user is changed with `updateUser(id: $userId, input: $input)`, whose input has the type `UserUpdateInput!`. The sample variables target `"user_abc123"` and set `firstName` to `"Jonathan"` and `department` to `"Engineering"`.